Three checks make up the entry level of screening for what reaches an AI agent: comparing the format of an input with an expected schema, capping its length at a maximum, and refusing anything obviously malformed. Anthropic's guide "Zero Trust for AI agents" groups them as "Basic input validation and length limits" and assigns them to Foundation, the lowest of its three tiers for input sanitization, below Enterprise and Advanced.